An analyst at a furniture retailer built a dashboard that sorts failed Claude Code runs into categories. She sorted on one field, `subtype`, and now a pile of failures sits under the label `"success"`.

She read the fields in the wrong order. In the Python Agent SDK (0.2.140 or later), a `ResultError` is raised when a run ends with an error result message, and the way to tell failures apart is to check `data["stop_reason"]` first, then `terminal_reason`, then `subtype`. The order matters because a failed final request has `subtype` `"success"`, and a declined response usually does as well.

```python
def classify(e: ResultError) -> str:
    if e.data.get("stop_reason") == "refusal":
        return "declined"
    if e.terminal_reason == "api_error":
        return "api error"
    return e.subtype or "unknown"
```

Here `data` is the raw result message payload.